To stop a request from leaving a PHP application while still giving the caller a response, such as one taken from a cache, use a middleware in the Anthropic PHP SDK. Every middleware is handed the request plus a closure, and both the later middleware and the actual sending sit behind that closure. A middleware that returns a response it already has and never invokes the closure bypasses both. Invoking it exactly once passes the request along as usual. The closure's name is `$next`.